**Running a managed MCP tool without a prompt in tasks**

To spare users an approval prompt for a managed MCP server's tool in Claude Desktop tasks on a third-party (3P) deployment, set that tool to `"allow"` in the `toolPolicy` of the server's `managedMcpServers` entry. Prompts can still appear in Code sessions, whether local or on an SSH host, because the setting grants no pre-approval there. Certain irreversible actions of built-in servers are stricter and require the `"allow"` to be written under the exact tool name, as in this fragment with a placeholder:

```json
"toolPolicy": { "exact_tool_name": "allow" }
```